The Scenario Comparison table in Task 5 (Report Assembly) of the initiating-coverage skill, part of the equity-research plugin in Anthropic's anthropics/financial-services repository, is extracted from the `Scenarios` tab built in Task 2's financial model. Metrics such as Revenue, EBITDA and margins form its rows, and Bull, Base and Bear form its columns. Task 5 also lists other supporting tables to extract: the cash flow statement, balance sheet highlights, key metrics dashboard, margin bridge, working capital schedule, TAM (total addressable market) sizing table and market share table.